**PDF token count: two components**

The PDF token count in a Claude API request is governed by how much text is extracted from the document and how many pages it has. Every page contributes twice: text tokens for its extracted words and image tokens for its page image. As a guide, text typically runs 1,500–3,000 tokens per page depending on density, and a page image uses at most 1,568 visual tokens on every model.